**`/v1/messages/count_tokens` with the `compact_20260112` edit**

`/v1/messages/count_tokens` accepts the `compact_20260112` edit of threshold compaction (Claude API beta, header `compact-2026-01-12`) yet never begins a compaction of its own. Its handling is limited to `compaction` blocks, the summaries from earlier requests, that the prompt already contains: it applies them when counting. The figure it returns is therefore the conversation's effective token count after previous compactions, which is the purpose it serves for a long-running chat or agent.